# Runbook: credentials from laptop to CI with the `ant` CLI

**Purpose.** A nightly job that summarizes build logs with Claude Opus 5.6 starts life on a developer's laptop and later moves to a CI pipeline. This runbook covers which Claude Platform credential to use at each stage. The deciding question is where the code runs.

**Stage 1: your own machine.** Install Anthropic's command-line tool, which is invoked as `ant`:

```bash
curl -fsSL https://platform.claude.com/install/ant.sh | sh
```

On a personal machine, the credential comes from signing in with the CLI. After that, one command confirms that the Messages API answers:

```bash
ant messages create \
  --model claude-opus-5-6 \
  --max-tokens 1024 \
  --message '{role: user, content: "Hello, Claude"}'
```

The three flags set the model ID, the token limit and the user message.

**Stage 2: CI or a server.** When the job moves into CI, or onto a server with an identity provider, switch to Workload Identity Federation.

**Stage 3: the exception.** Some third-party tools need a key. A Developer API key exists for situations like that one, where neither CLI sign-in nor Workload Identity Federation works.

**A limit on keys.** On January 7, 2027, Claude Platform blocked sensitive actions for API keys by default. From that date, an API key in a Claude Console organization could by default no longer carry out sensitive actions, and inviting members was the named example. If the job's key was also reused by a script that invites teammates, check that script against this default.